**Q: Will the budget skill in LinkedIn Ads Optimizer adjust my bids and tell me what results to expect?**

Bids and spend stay as they are. The `linkedin-ads-budget-bidding` skill in the LinkedIn Ads Optimizer – Automations.app plugin for Claude is a review tool. It looks at LinkedIn Ads budgets, pacing, bid strategy, frequency and cost tradeoffs, and its marketplace description sets two limits: it works "without changing spend or forecasting unsupported outcomes." The second limit means that, by Automations.app's description, the skill does not predict results that lack support. The first matches the plugin as a whole, which is listed as making no account writes, uploads or spend.